**How the Zoom Meeting SDK gets initialized on Android under React Native**

To start the Zoom Meeting SDK on Android, the React Native wrapper relies on its native layer for that platform, called the Android bridge. According to the Meeting SDK React Native reference in the Zoom plugin, which is a partner-built plugin for Claude kept in the anthropics/knowledge-work-plugins repository on GitHub, the wrapper type is set to 2 for this step. The method involved is `ZoomSDK.initialize(...)`, and the setting is written as follows:

```
wrapperType = 2
```